A hotline tip arrives with no name on it, and the general counsel of a retail chain wonders whether a case record can be started when nobody knows who complained.

It can. In Anthropic's claude-for-legal repository, the employment-legal plugin's internal-investigation skill gives Claude a `log.yaml` template whose complainant field accepts a name, a role or "anonymous". The file opens with the work-product header from the plugin config, which differs by user role:

```yaml
# [WORK-PRODUCT HEADER — per plugin config ## Outputs — differs by role; see `## Who's using this`]
matter: "[matter name]"
matter_slug: "[slug]"
opened: "[ISO date]"
attorney_directed: [true/false]
allegation: "[plain-language summary]"
complainant: "[name/role or anonymous]"
respondent: "[name/role]"
conduct_timeframe: "[approximate dates]"
investigation_type: "[HR/financial/executive/whistleblower/other]"
status: open
last_updated: "[ISO date]"

issues:
  - "[Issue 1 — derived from allegation, e.g. 'alleged hostile work environment']"
  - "[Issue 2 if applicable]"

entries: []

evidentiary_gaps: []
```

The `issues` list is derived from the allegation, while `entries` and `evidentiary_gaps` start empty. The skill cautions that the header marking does not itself create privilege.